Scores in a hackathon's judging tool agree too neatly. Each project gets several agent judges, each saves notes to disk, and the later notes echo phrases from the earlier ones.

The judges are threads in a dynamic workflow run, a multi-phase job on Claude Managed Agents (beta). Every thread has its own conversation history, but all of a run's threads share the session's container and files. One judge's notes are within reach of the next.

Independence has to come from the prompts. When reviewing the workflow, the developer checks whether agents meant to judge independently are kept from each other's files. If they aren't, the main agent's system prompt can carry the rule:

```text
State this to every agent word for word: read only the project's files
and your own notes, never another judge's notes or scores.
```